Stopping a Discord bot from sending pairing-code replies to strangers is the last step in setting up the Claude Code Discord plugin. The plugin starts out on the `pairing` policy, which exists to capture IDs and should be replaced after the user is in. Claude can be asked to make the switch, or the user can run `/discord:access policy allowlist`, which moves the plugin to the `allowlist` policy.